**`package.json` contents that stop a Claude Code plugin's dependency install**

Adding a dependency to a plugin's `package.json` without updating the lockfile makes Claude Code skip the automatic install, because the two files must name the same dependencies. The install likewise doesn't happen from an npm lockfile when npm `overrides` is set, or from `bun.lock` when Bun `patchedDependencies` is set. When it does run, the installed versions are precisely those pinned in the lockfile, a limit called frozen resolution.